Elena pastes a twenty-line specification into Claude Code and spots a mistake in the opening sentence and another near the bottom. Getting there one character at a time takes longer than the fixes.

With Claude Code's vim editor mode on (`/config` → Editor mode), she presses `Esc` for NORMAL mode, where keys move the cursor instead of typing. `gg` goes to the beginning of the input and `G` to the beginning of the last line. Within a line, `0` reaches the start, `$` the end, and `^` the first non-blank character. `w` advances to the next word, `e` to the end of a word, and `b` steps back to the previous word. For small adjustments, `h`, `j`, `k` and `l` move left, down, up and right, and `Space` also moves right.